# Support reply: "I deleted the block the error named and it still fails"

Thanks for the details on your `claude-opus-5-5` integration with the Claude API. You reported this 400 error:

```text
messages.1.content.0: Invalid `signature` in `thinking` block. The block is bound to a different conversation. Remove the block, or set `thinking.block_binding.prefix_mismatch_behavior` to "drop_block".
```

The prefix `messages.1.content.0` locates the thinking block that was rejected because content before it changed. Although the message says to remove the block, taking out that one alone isn't enough, which matches what you saw.

To get the conversation moving, add the header `anthropic-beta: thinking-binding-controls-2026-08-01` and put this in the request, with `type` set to `"adaptive"`:

```json
{
  "thinking": {
    "type": "adaptive",
    "block_binding": {
      "prefix_mismatch_behavior": "drop_block"
    }
  }
}
```

If you use one of Anthropic's SDKs, make the call through the beta Messages method and pass `thinking-binding-controls-2026-08-01` as the beta. Should the error go on requesting the header, it isn't arriving at the API.

This route is the wrong one in two situations. If your requests turn thinking off, or if the change was that you removed a secret, personal data or injected text, remove the thinking by hand.

You mentioned that users resume saved chats. The API keeps no memory of `"drop_block"` from one request to the next, so every later request in an affected chat needs it. A saved chat still contains the change after you repair your code, so save the setting alongside the chat. You can stop sending it when the invalid blocks are no longer in the history.